The marketplace listing for Netlify Skills, a Claude Code plugin with Netlify platform knowledge, offers example prompts that show what to ask Claude. Four of them are "Create a serverless function that handles POST requests at /api/submit", "Set up Netlify DB with Drizzle ORM and create a users table", "Add an edge function for geolocation-based redirects" and "Configure image CDN transforms for responsive thumbnails".